The Compliance API endpoint `GET /v1/compliance/apps/artifacts/{artifact_version_id}/content`, named Download artifact content in the Claude API, returns the full text content of an artifact version. Which version comes back is decided by the `artifact_version_id` value placed in the path. A request made with `claude_artifact_version_abc123` in that position, for example, returns the complete text of the artifact version carrying that ID.